Priya leads a small team that builds phone and tablet apps for field technicians at a utility company. Her developers already work with SAP's mobile toolkit, and she wants to know whether an AI assistant can help them with that work inside Claude.

The Claude marketplace has a plugin for this purpose, the SAP MDK MCP Server. Its listing describes it as "AI-assisted development of SAP Mobile Development Kit (MDK) applications." MDK is the abbreviation for SAP Mobile Development Kit, the toolkit her team uses, so the plugin is aimed at the kind of app they build. To get it, Priya opens the SAP MDK MCP Server page in the Claude marketplace and selects the "Add to Claude" button, which opens in a new tab.